Yuki runs Claude Code with its sandbox turned on and asks Claude to run a shell script that drops a new instructions file into the project's skills folder. The write doesn't go through, and she suspects that her file permissions are broken.

The behavior came from Claude Code 2.1.38 (February 10, 2026), which blocked writes to the `.claude/skills` directory in sandbox mode. The block was reported for sandbox mode, so Yuki can add the file herself from her own editor or terminal. The same release included a second hardening change: it improved heredoc delimiter parsing to prevent command smuggling. A heredoc is the shell construct that feeds a block of inline text to a command until a delimiter word appears, and smuggling means hiding an extra command in such input.